**Plugin command-line tools in the Chat sandbox**

A plugin's command-line tool, once added to the advanced file analysis sandbox (the isolated local VM where Claude runs code during Chat in Claude Desktop on third-party, or 3P), can reach the hosts that its plugin declares. An admin doesn't have to add those hosts to `allowedEgressHosts`, the list that governs network access for other sandbox commands. The tool keeps this access even when the list is unset or empty. Network access in this sandbox requires Claude Desktop 2.42304.0 or later.